**Skills included in the Operations plugin**

The Operations plugin for Claude lists six skills under "What's included" on its marketplace page: `capacity-plan`, `change-request`, `compliance-tracking`, `process-doc`, `process-optimization`, and `risk-assessment`. A skill here is a named component of the plugin aimed at one kind of task, and each comes with a short description of what it does and when it should be used or triggered.